The task description is the first step in creating course materials with Claude. In it, the user describes the kind of materials wanted, drawing on their handwritten notes and course objectives. One example comes from a math professor who has handwritten integration notes with equations and a typed outline of topics. The professor's request reads: "Craft a professional-looking LaTeX document, resembling a published textbook page with colored boxes and precise equations, then convert it to PDF."